At an events agency, a cleanup script takes finished conference channels out of Claude Tag. Several requests fail with `400` and the error code `slack_channel_enabled`, and the developer considers switching Claude off for the entire workspace to get past them.

The workspace is the wrong place for the fix. In the Claude Tag API (beta, for Claude Enterprise organizations only), a request to remove a channel usually needs Claude off. When Claude is on, either by the channel's own setting or by an inherited one, the request removes nothing and returns `400` with `slack_channel_enabled`. The remedy is to turn Claude off on the channel itself, not on its workspace.

The script therefore takes two steps per conference channel: turn Claude off on that channel, then send the removal. One exception exists: an organization with a restricted compliance configuration, such as zero data retention, can remove a channel while Claude is on.